**Image labels in `ask_with_zoom_tool()`**

`ask_with_zoom_tool()`, the Python helper in the Claude Cookbook zoom-tool recipe, places a text label before each image in the prompt. The label gives the image's index and its pixel dimensions. With several images in play, the index lets Claude name the one it wants magnified, and the dimensions tell it which coordinate space applies. In the code, `views` holds the pre-resized copies that Claude sees.

```python
for i, view in enumerate(views):
    content.append({"type": "text", "text": f"Image {i} ({view.width}x{view.height} pixels):"})
```